**Tutorial: sorting Message Batch replies into hashes keyed by `custom_id` (Ruby)**

A shop has sent one Claude API request per product in a Message Batch, asking for a description of each. Every request was given a `custom_id` built from the product code, such as `"sku-1042"`. The batch has ended, and the replies must be attached to the right products. `batch` is the object returned when the batch was created.

```ruby
replies  = {}
problems = {}

client.messages.batches.results_streaming(batch.id).each do |entry|
  result = entry.result
  case result.type
  when :succeeded
    text = result.message.content.filter_map { |block| block.text if block.type == :text }.join
    replies[entry.custom_id] = { text: text, stop_reason: result.message.stop_reason }
  when :errored
    problems[entry.custom_id] = result.error.error.type
  else
    problems[entry.custom_id] = result.type
  end
end
```

Both hashes use `entry.custom_id` as the key. Position would be unreliable: entries can arrive in any order, so the first one read need not belong to the first product submitted.

The `case` covers all four result types. Succeeded results carry a message in `result.message`. Errored ones record `result.error.error.type`, a path in which `error` occurs twice. Whatever reaches `else` is `:canceled` or `:expired`, and the type itself is stored.

For the text, `filter_map` returns `block.text` for blocks whose `type` is the Symbol `:text` and drops the others, and `join` combines the pieces into one String.

The code saves `stop_reason` beside each text on purpose. Refused and cut-off replies are also classed as `:succeeded`, so `replies` may contain items that are not usable descriptions. Review `stop_reason` before publishing any of them.